Months after linking Claude to a university's course-catalog tools, an engineer tidies the firewall. One rule, outbound access to `api.anthropic.com`, was labelled "first install only", so he plans to delete it for good.

That label is wrong for MCP tunnels in Claude Enterprise. The setup component of the tunnel stack, called `setup`, connects to `api.anthropic.com` on TCP 443 during each run with a setup token, the credential that such a run uses. The first installation is one of those runs. A later replacement of the CA (certificate authority) is another.

He should therefore make sure that outbound TCP 443 to `api.anthropic.com` is allowed whenever `setup` runs with a setup token, and relabel the rule to mention CA replacement. The rules for the two relay hostnames belong to `tunnel-client` and do not stand in for this one.